A project's test results file, called `test-results.json` unless `RESULTS_FILE` sets another name, can be protected so that a Claude Code agent must open evidence before touching it. The user has to create the file but may structure it freely, because only its existence and the prior opening of evidence are checked. The hook doing this guarding is the verify gate, `verify-gate.sh`, from Anthropic's repository anthropics/cwc-long-running-agents.